**Deactivate or archive: can I undo either?**

*Want to switch off a Claude API key I think is unused. Might be wrong. Safest option?*

Deactivate it. With Anthropic's Admin API, deactivation is reversible and archiving is not. In the Python SDK, through the beta `client.beta.organization` namespace (`anthropic>=1.1.0`):

```python
key = client.beta.organization.api_keys.update(key.id, status="inactive")

# Turn it back on if something still needed it
key = client.beta.organization.api_keys.update(key.id, status="active")
```

Reversible doesn't mean harmless: a deactivated key starts failing requests immediately, so anything still using it breaks until you set `status="active"` again. Save archiving for keys you're certain are finished, because an archived key can't be brought back.